Orders reach a custom furniture workshop's quoting tool a few times an hour, too far apart for its long materials guide to stay reusable for the default five minutes. The developer wants the price of keeping it longer before picking a model.

Prompt caching on the Claude API offers a 1-hour cache duration at additional cost. Writing to that cache costs 2 times base input, per million tokens (MTok):

| Models | 1-hour cache write per MTok |
| --- | --- |
| Claude Fable 5.2, Mythos 5.2 | $16 |
| Claude Fable 5.1, Mythos 5.1, Fable 5, Mythos 5 | $20 |
| Claude Opus 5.6, 5.5 | $8 |
| Claude Opus 5, 4.8, 4.7, 4.6, 4.5 | $10 |
| Claude Sonnet 5.6, 5.5, 5 | $4 |
| Claude Sonnet 4.6 | $6 |
| Claude Haiku 4.5 | $2 |

Claude Mythos 5.2, 5.1 and 5 have limited availability.